**Style guide entry: naming, describing and classifying a new custom tool for Claude Managed Agents**

Custom tools are executed by your application. Each definition may include a `permission_policy` next to its `input_schema`, with `always_allow`, `always_ask` or `auto` as the options. Omitting the field is itself a choice, since the tool then receives `always_allow`.

**Classify the tool with four questions.**

1. Must a person approve each call?
2. Are the tool's effects impossible for you to undo?
3. Should relayed end-user text alone be insufficient to make it run?
4. Does the client check `evaluated_permission` on each `agent.custom_tool_use` event before running a call?

A yes to any of the first three points to `always_ask`. Otherwise, a yes to the fourth makes `auto` the recommended setting for a new tool. An existing tool keeps its policy unless its owner asks for a change.

**State the effect in the description.** The `auto` policy relies on the tool's name and description, so the text has to say what the tool changes. A description such as "Handles playlists" gives no such information. This definition does:

```json
{
  "type": "custom",
  "name": "rename_playlist",
  "description": "Change the title of one playlist. Tracks and their order are not modified.",
  "input_schema": {
    "type": "object",
    "properties": {
      "playlist_id": { "type": "string" },
      "title": { "type": "string" }
    },
    "required": ["playlist_id", "title"]
  },
  "permission_policy": { "type": "auto" }
}
```

A sibling tool that deletes a playlist with no way to restore it falls under the second question and takes `always_ask`.